**GitOps team here. I assumed the Helm removal steps for a Claude Enterprise MCP tunnel don't apply to us at all. Wrong?**

Mostly wrong. Installs managed by Argo CD or `kubectl apply` (Kustomize counts) use the Helm instructions anywhere their own tool has no specific ones. Stopping the stack differs in two ways. On Argo CD, automated sync must be turned off before you scale down. And both tools drop `helm uninstall` along with the `&&` in front of it:

```bash
kubectl -n mcp-tunnel scale deployment/mcp-tunnel --replicas=0
kubectl -n mcp-tunnel wait --for=delete pod --timeout=330s \
  -l app.kubernetes.io/instance=mcp-tunnel,app.kubernetes.io/component=gateway
```

After the pods are gone, delete the install's Argo CD Application or the resources in its manifests.